A performance monitoring dashboard for an embedded Zoom meeting can draw on join metrics from `onJoinSpeed`. Other happenings in the Zoom Meeting SDK for Web's full-page Client View have events too: chat (`onReceiveChatMsg`), recording status (`onRecordingChange`), screen sharing (`onShareContentChange`), the waiting room (`onUserIsInWaitingRoom`), and users joining, leaving or being updated (`onUserJoin`, `onUserLeave`, `onUserUpdate`). An app listens for any of them by passing the event's name and a handler to `ZoomMtg.inMeetingServiceListener`.

```javascript
ZoomMtg.inMeetingServiceListener('onJoinSpeed', (data) => {
  console.log('Join speed metrics:', data);
});
```